**Every project seems to be missing**

Project after project returns `404` from the Claude Admin API's project tags endpoints, so the IDs may not be at fault. The organization may lack access, the Admin API key may belong to a parent organization when it should come from the one holding the projects, or the request may omit `ce-project-tags-2026-10-09`, the beta header required each time. To confirm that the endpoints are unavailable to the request, keep the key and headers unchanged and list your tag keys: a `404` there settles it.